`max_input_tokens` (the context window) and `max_tokens` (the output limit) are the Models API fields that report a Claude model's live token limits. The listed limits do not tell most current models apart: Fable, Mythos, Opus, Sonnet and Claude Haiku 5.5 all have 1M context and 128K output. Claude Haiku 4.5 alone differs, with 200K context and 64K output. In the Python SDK:

```python
m = client.models.retrieve("claude-opus-4-8")
m.max_input_tokens   # 1000000
m.max_tokens         # 128000
```